A university lab hosts research agents on a self-hosted Claude Managed Agents server. Its directory has dozens of groups such as `lab-genomics` and `lab-optics`, and the administrator does not want to type out each one. Some people belong to both a lab group and the IT group.

The `roles` field in an `auth.issuers` entry, which describes one trusted OpenID Connect issuer, maps groups to access. It is a list of `group` and `role` pairs, and the role is `admin`, `developer` or `user`. A group value matches exactly or works as a pattern: `*` stands for any run of characters and `?` for a single character.

```yaml
auth:
  issuers:
    - name: campus
      issuer_url: https://sso.example.edu
      audiences: [research-agents]
      roles:
        - group: "lab-*"
          role: user
        - group: it-admins
          role: admin
```

When several pairs match, the highest role wins. Someone in both `lab-optics` and `it-admins` becomes `admin`.